**Is `groups = actor.get("groups") or []` okay in my Python verdict handler?**

No, that line merges two cases that Inference hooks (Claude Enterprise only) keep apart. An empty `actor.groups` list says the user is in no groups. Null or absent says Anthropic doesn't know the groups, and your AI security server needs a default policy for that.

```python
groups = actor.get("groups")
if groups is None:
    ...  # unknown: apply your default policy
```

You will hit the unknown case on every request whose `actor.id` is null, such as a connection test and many requests from Claude Tag. It also occurs when Anthropic can't look up the groups.